Devon has inherited an old integration that drafts shipping notices. It forces every reply to open with "Dear customer," by writing those words at the end of the prompt, and he is moving it to Anthropic's Messages API. The technique is called pre-filling: the developer supplies the start of Claude's response and Claude carries on from there.

The Claude Cookbook guide "Retrieval augmented generation" (July 2, 2024, written for Claude 3-era models) described how each API handled it. In the Text Completions API, part of the response was pre-filled by including it in the prompt. In the Messages API, the developer gave the last input message the `assistant` role, and the response continued from that content.

On a Claude 3-era model, Devon would send the order details first and end with an `assistant` message containing "Dear customer,". That description dates from 2024 and says nothing about later models.